The `reconcileLaggingMeetings` scheduler, an example in the Zoom plugin's distributed meeting fallback architecture (repository anthropics/knowledge-work-plugins), finds meetings whose stored state has fallen behind and repairs them. It asks the state store for lagging meetings with `listLagging(ageMs, limit)`, passing an age of `5 * 60_000` milliseconds (5 minutes) and a limit of 250 meetings. Each result is then passed to `reconcile(meetingId, hostUserId)` sequentially, because the call is awaited inside a `for` loop.

```ts
const lagging = await deps.stateStore.listLagging(5 * 60_000, 250);
for (const item of lagging) {
  await deps.reconcile(item.meetingId, item.hostUserId);
}
```